Choosing a posture on customization in Claude Enterprise starts with the Owner laying out the available options and what each one would ask of the organization's members. The audience for that comparison is whoever is responsible for change management and enablement; an AI Center of Excellence is one example. When the Owner cannot set the posture alone, the security lead is brought in too. Claude Academy names this rollout decision Governance.